**Describing your own product accurately in a teardown**

For a competitive matrix to show what your team really built and designed, Claude needs something other than the marketing claims on your public site. In a Claude Cowork competitive teardown, the fix is to direct Claude away from the company website when it fills in your side of the comparison and toward internal material, for instance your docs and Figma.